The Anthropic and Google Cloud webinar "Deploying multi-agent systems using MCP and A2A with Claude on Vertex AI" concentrates on practical implementation. It covers building multi-agent systems with two standards, Model Context Protocol (MCP) and the Agent-to-Agent protocol (A2A), while running Claude on Vertex AI. The presenters use live demonstrations and real-world examples to show what these standards enable between agents, including tool integration, context sharing and task delegation.